An advisor who replies from her phone tends to type "yes" and move on. When a message holds several questions, that one word can be ambiguous, and one of the questions may concern a permanent write.

The `/pre-meeting` skill of Anthropic's Claude for Financial Advisors plugin handles this through timing and order. Claude is told to ask about saving a portfolio to the analytics platform as late as possible while still before the save: once the listing of saved portfolios and the security search are back. The request shares a message with any question still open, such as a proxy or exclusion for a position that wouldn't resolve, and comes last so that a bare "yes" plainly answers it. Claude then ends its turn. Where the advisor is being asked which saved portfolio to use, that question's new-save option serves as the request instead.